A product lead at a small logistics software company notices that her team stalls whenever a new AI model comes out. Someone asks whether they should switch, nobody has a dependable way to answer, and the discussion drifts into guesses about which option suits their own work.

The Code with Claude London session "Picking the right model" addresses this problem. It covers hands-on techniques for testing models and comparing them against your own use case. Its stated aim is that you can make a confident call each time a new release ships, which is the recurring decision her team keeps facing.

A recording of the session is offered on claude.com. She can open https://claude.com/code-with-claude/session/ldn-picking-the-right-model and choose "Watch recording" to see it.